Starting from a faster baseline, a Claude Opus 5.5 lead with optional helpers gained less from being hurried than a single agent did. Unprompted about time, it finished the typical DRACO research task in roughly half the single agent's time, at 3.3 points less score. Prompting it then trimmed 17% of time and 20% of cost on that typical task, for 1.6 points. Humanity's Last Exam showed a time change within 3% on the typical question and no clear score effect. The prompting was Anthropic's time-matters sentence and elapsed-time clock, tested on the Claude API on September 24, 2026.